A GitHub Actions step guarded by `if: failure()` can trigger a Claude Code routine (a saved configuration in Claude Code on the web) when CI fails. The step loads the routine's fire URL and bearer token from secrets into `env`, then posts the workflow, run ID, and ref to the experimental routine fire endpoint.

```yaml
- if: failure()
  env:
    ROUTINE_FIRE_URL: ${{ secrets.ROUTINE_FIRE_URL }}
    ROUTINE_FIRE_TOKEN: ${{ secrets.ROUTINE_FIRE_TOKEN }}
  run: |
    curl -X POST "$ROUTINE_FIRE_URL" \
      -H "Authorization: Bearer $ROUTINE_FIRE_TOKEN" \
      -H "anthropic-version: 2026-10-21" \
      -H "Content-Type: application/json" \
      -d "{\"text\": \"CI failed: $GITHUB_WORKFLOW run $GITHUB_RUN_ID on $GITHUB_REF\"}"
```